**Finding the remote server's files after a Claude Desktop SSH remote session**

To find the remote server's log, socket, or token on the host of a Claude Desktop SSH remote session, look in `~/.claude/remote/run/<id>/`. The server itself is in `~/.claude/remote/srv/<version>/`, and the Claude Code engine is in `~/.claude/remote/ccd-cli/`. Plugins that were synced from the user's device land in `~/.claude/remote/plugins/<id>/`. The server's record of which folders sessions have worked in is `~/.claude/remote/session-folders/`. All five paths share one parent in the SSH user's home directory, `~/.claude/remote/`.